**When the user needs a slider, color picker or form**

Some decisions do not fit a short list of labels. A user might need to drag a slider, choose an exact color or fill in several fields at once, all of which go beyond the four short options that `AskUserQuestion` permits. The transport does not need rethinking: as in the AskUserQuestion HTML previews demo (TypeScript), a promise is held open on the server until the browser supplies the response. What changes is the tool. Give the Claude Agent SDK a custom tool, with an input schema shaped like the data that the interface gathers.